**I assumed Anthropic's email-agent demo defines a whole team of subagents, one for drafting, one for sorting, one for search. Is that what its CLAUDE.MD lists?**

No. Under its "Available Subagents" heading, email-agent/agent/CLAUDE.MD in the anthropics/claude-agent-sdk-demos repository lists a single subagent, inbox-searcher. The file gives its purpose as "Email search specialist for finding relevant emails through iterative searching". The guide does speak of subagents in the plural, saying that each is specialized for specific types of operations, and the inbox-searcher entry is numbered 1, but no second entry follows it. No drafting or sorting subagent appears in that list.